The lead of a mobile team at an agency gets asked what spending caps sit on his team's workspace in the agency's Claude Console organization. He does not want to wade through the caps for every other team.

The optional `workspace_id` query parameter of the Claude API's List Spend Limits endpoint narrows the list. `GET /v1/organizations/spend_limits` then returns only the limits whose `scope.workspace_id` is that workspace. Workspace IDs have the form `wrkspc_...`.

```bash
curl "https://api.anthropic.com/v1/organizations/spend_limits?workspace_id=$WORKSPACE_ID" \
    -H 'anthropic-version: 2026-10-21' \
    -H 'anthropic-beta: spend-limit-reads-2026-09-26' \
    -H "Authorization: Bearer $ANTHROPIC_API_KEY"
```

This filter is for Claude Console organizations only; any other organization gets a 400 error. The endpoint is in beta, hence the `anthropic-beta` header, and listing a Console organization's limits is in an early access preview that the agency requests through its Anthropic account team.